**With and Without: How the employment-legal Plugin Handles Missing Inputs**

The employment-legal plugin in Anthropic's claude-for-legal repository is designed to work whether or not the user brings connectors and documents. Its cold-start-interview skill, which sets the plugin up, pairs each input with an alternative.

| Input | When present | When absent |
|---|---|---|
| HRIS (Workday, BambooHR, Rippling, ADP) | Features that need it work | Leave tracking uses a local register |
| Box | Document pulls are automatic | The user pastes documents |
| Jurisdiction table, state-by-state coverage memo, or HRIS list of active employee locations | Claude extracts the footprint | Claude asks questions, then offers an editable jurisdiction table |
| Termination checklist or severance template | Triggers are extracted from it | Claude asks questions, then offers a termination-review checklist and high-risk-flag memo formatted for HR partners |

An HRIS is an HR information system. Alongside it, the plugin can work with document storage (Google Drive, SharePoint, Box) and Slack. None is required, since core features need only file access and unconnected features fall back to manual instead of failing silently. To add Box, a Claude Cowork user follows Settings → Connectors → Add → Box → sign in, while a Claude Code user adds the Box MCP to their config or goes through `/mcp`.

The footprint is the map of where employees are located. Without a document, the interview builds it by asking for every US state with at least one employee, every country outside the US, whether the company is remote-first or office-based, and which state has the most employees. That last state serves as the default jurisdiction for questions that do not specify one. By either route, the result feeds /wage-hour-qa, /worker-classification, /hiring-review, /termination-review and /policy-drafting, as wage-hour answers, classification checks and handbook supplements all branch on jurisdiction.